**Keeping sign-off meaningful with 600 test cases**

Asking an owner to approve 600 eval inputs for their Claude application invites a yes without reading, and that defeats the purpose of the approval. The set can stay large if the coverage is shared. Code checks the bulk of the cases programmatically, and the owner gives real attention to a smaller selection spread across the kinds of case in the set. That selection is called a stratified sample.